Workspace ID retrieval closes out the four-step setup of Claude Models on Google Cloud (Anthropic managed), the Claude API that Anthropic runs and you reach through your Google Cloud project. The ID is found in the Claude Console. While you have the Console open in step 4, find it, copy it and pass it to your developers, because everyone who calls this offering needs it.